Giving every inbound lead an owner before any rep starts work is the opening task in Shahboz Ibragimov's Claude Managed Agents fleet, the Nakama. It involves reading the day's queue, weighing lead counts and priority, checking which reps are in, and assigning each lead to the right person. A report of all leads received and all leads assigned then goes to a dedicated Slack channel so that Ibragimov, an Anthropic business development representative in Japan, can track the handoff. The agent responsible, per his October 2026 article, is Furiwake, meaning "sorting."